`OTEL_EXPORTER_OTLP_ENDPOINT` and `OTEL_SERVICE_NAME` are the two environment variables that point the Claude Agent SDK at an OpenTelemetry collector, according to the Claude Cookbook recipe "Hosting your agent", which hosts a Python agent. The SDK emits OpenTelemetry spans for every turn and tool call. The variables go in `docker-compose.yml`, `modal_app.py` or a Kubernetes Deployment, and the agent's HTTP server, `server.py`, needs no code changes.

```bash
OTEL_EXPORTER_OTLP_ENDPOINT=http://your-collector:4317
OTEL_SERVICE_NAME=research-agent
```